**The top-level `id` of a rate-limit entry**

The top-level `id` on an entry from the Claude API's `GET /v1/organizations/rate_limits` identifies that rate-limit entry. It stays stable within your organization but differs between organizations. Pass it as `rate_limit_id` when you set a workspace's overrides for the entry's group. Don't confuse it with `group.id`, which is the separate identifier of the group itself.